Receiving only an event `type` and `id` in each delivery keeps Claude Managed Agents webhooks small, but it does not change how the product is classified for data retention. Managed Agents, which is in beta, and its webhooks cannot be used with zero data retention unless Managed Agents is self-hosted under Legacy ZDR, which is the sole exception. Every other arrangement carries the ZDR (zero data retention) status "Not eligible".